**What Claude produces from differential expression datasets**

Claude works through differential expression datasets, which record how gene expression differs between conditions, in several steps. It examines the data, performs pathway enrichment analysis to find the pathways or gene sets that are enriched in each group, and creates visual representations of expression patterns, such as heatmaps. It also identifies the key biological processes enriched in each condition. In an adult versus pediatric liver example, Claude reported CYP450/drug metabolism as adult-biased and extracellular matrix as pediatric-biased.